**Briefing: Motion and Backgrounds in the re:Invent 2025 Demo's Aesthetics Prompt**

*Subject.* This briefing covers two XML-tagged blocks, `<use_animations>` and `<use_creative_backgrounds>`, in `prompts/FRONTEND_AESTHETICS_GUIDE.md`. The file is a prompt guide for Claude's frontend generation in `anthropics/riv2025-long-horizon-coding-agent-demo`, a repository that is archived and no longer maintained.

*What the animation block asks for.* Micro-interactions are to be built with the Web Animations API, CSS transitions and modern CSS animations. The guide calls this "a key aspect of success" and singles out the first page load as the moment that deserves a beautifully orchestrated animation, because its stated goal is to surprise and delight users at the UI's first reveal.

*Limits on how motion is built.* Effort should go to high-impact animations that enhance the visual experience. CSS-only solutions are favored where possible. When JavaScript is needed, it should be concise and modern.

*What the background block asks for.* Where relevant, a designed and contextually appropriate background replaces a plain solid color, and its job is to establish atmosphere. The toolkit consists of parallax effects with fixed positioning, SVG patterns for scalable textures, geometric patterns made with CSS Grid, layered pseudo-elements for depth, and animated CSS gradients.

*Limits on how backgrounds are built.* For performance, CSS-only implementations that use transform/opacity come first. The guide also takes a position on quantity: "One sophisticated background creates more impact than multiple competing elements."

*Common thread.* Both blocks state a preference for CSS-only work. The background block gives performance as its reason, while the animation block adds the rule about keeping any JavaScript short.